An agent that hunts for used-car listings shows buyers a running activity feed. Its developer wrote a keyword filter to separate Claude's status notes from its reasoning, and the filter keeps guessing wrong.

The trouble comes from `display: "summarized"` in the Messages API `thinking` field. With that value, progress update blocks hold summary text with nothing that tells it apart from reasoning. The other values treat progress update blocks differently: `"updates"` gives summary text, `"titles"` gives at most one title, and `"omitted"` leaves them empty.

For a feed, `"updates"` fits, because it also leaves reasoning blocks empty, so the text that remains is progress:

```json
{
  "thinking": {"type": "adaptive", "display": "updates"}
}
```

This value is in beta and needs the `thinking-display-updates-2026-08-18` header. `"titles"` needs `thinking-display-titles-2026-12-01`, while `"summarized"` and `"omitted"` need none.